Tobias maintains a backend for a translation agency. He keeps a database table that records each document his service has sent to the Claude API, and he is writing a cleanup function. He is unsure what the function has to pass in to identify the document that should be removed.

The Claude API's Delete File endpoint, `DELETE /v1/files/{file_id}`, has exactly one path parameter. A path parameter is a value placed inside the URL itself. Here it is `file_id`, a string that holds the ID of the file to delete. An ID looks like `file_011CNha8iCJcU1wXNR6q4V8w`, so his function builds this request:

```
DELETE /v1/files/file_011CNha8iCJcU1wXNR6q4V8w
```

His table therefore needs a string column with each file's ID, and the cleanup function substitutes that value into the path.